**Is there a plugin that checks every day whether my `gh` command-line tool is still working?**

Yes. GitHub CLI Health Check is a plugin listed in the Claude marketplace at claude.com/marketplace/plugins/github-cli-health-check. It runs a daily health check of the GitHub CLI, the `gh` command-line tool. Its listing calls it "dual-path" because the check runs in two places: as a Claude Code cloud Routine and as a Cowork scheduled task. The plugin includes a skill named github-cli-health-check, which verifies that `gh` is installed and authenticated, lists repos, and checks the API rate limit.